Eleven speakers who still owe bios means eleven nearly identical reminders, each needing a different session topic plus the deadline. Reviewing, personalizing and sending those messages stays with the event organizer, while the drafting can be handed off. Claude writes such batches of similar follow-up emails when asked, for example as a next step in the conversation where it built the speaker tracker.